**Q: I've built a few Claude Code plugins, and one command that loops over items with an MCP tool is slow. My guess is that a single filtered query would be better than a call per item. Is that the standard advice?**

It is. For performance issues with MCP (Model Context Protocol) tools, the first check in the plugin-dev toolkit's mcp-integration guide is whether queries are batched instead of made as individual calls. Its example prefers one `mcp__plugin_api_server__search` call with filters over calling `mcp__plugin_api_server__get_item` for each item ID. Three more checks follow: results should be cached when appropriate, the command should make no unnecessary tool calls, and calls should run in parallel when possible, meaning when the tools don't depend on each other.